**!mute and !unmute in Claude Tag**

`!mute`, used in a thread, quiets Claude Tag in that thread only, and `!unmute` reverses it. A plain-language message also quiets a single thread when it is sent in that thread:

```
@Claude only respond when I @-mention you.
```

Both options are scoped to one thread, unlike the channel's Respond automatically setting, which controls untagged replies for everyone in the channel.